Staff at a Claude Enterprise organization might use Claude in Chrome in the morning, Claude for Microsoft 365 after lunch, and Cowork or claude.ai later on. Their colleagues use Claude Code in the CLI and Claude Tag in Slack. The inference requests behind all these conversations and sessions, on web, desktop and mobile alike, go to the same AI security server for a verdict, and that product list isn't exhaustive. Only one hook is needed under Inference hooks, though its file checks (beta) reach fewer places.